**17 U.S.C. § 411 and Fourth Estate**

Section 411 of Title 17 requires registration, or preregistration, as a precondition to filing a copyright infringement action in US federal court. *Fourth Estate Public Benefit Corp. v. Wall-Street.com, LLC*, 586 U.S. 296 (2019), established that registration means actually issued and not just applied for. The infringement-triage skill in the ip-legal plugin of anthropics/claude-for-legal cites both authorities in its copyright mode. It tells Claude to flag registration status and, if the work is not registered, to flag the practical bar on filing.